**We have a few internal MCP servers that only live on our private network. I assumed that letting Claude reach them means asking the network folks to open a port on the firewall for incoming traffic. Is that right?**

Not if you use MCP tunnels on Claude Enterprise. Anthropic says this feature connects Claude to MCP servers inside your private network without opening inbound firewall ports. Your network staff still have work to do, because your infrastructure team runs the tunnel software inside your network. Anthropic's diagram for the feature shows Claude next to a private network in which one tunnel links out to several MCP servers. MCP tunnels are generally available on Claude Enterprise, except for HIPAA-ready organizations.